**`firstPage` and `pages` on `"parts"` reads (TypeScript Agent SDK)**

`firstPage` and `pages` are optional fields of the `"parts"` variant of `FileReadOutput`, the `Read` tool's result in the TypeScript Agent SDK. `firstPage` is the document page number of the first extracted page, and it labels the page images in the `tool_result` content. `pages` is in-process only. The page-image bytes are delivered as image blocks in the `tool_result` content and aren't retained on the emitted `tool_use_result`, so the key is absent there.

```typescript
type PartsRead = {
  type: "parts";
  file: { filePath: string; originalSize: number; count: number; outputDir: string };
  firstPage?: number;
  pages?: {
    base64: string;
    mediaType: "image/jpeg" | "image/png" | "image/gif" | "image/webp";
    error?: string;
  }[];
};
```